The **Model** setting in Claude Tag determines which model new sessions in a scope start on. For the whole organization, it is the **Model** row on the main Claude Tag admin page; each Slack workspace and each channel has the setting on its own page too. The picker lists the models your organization allows for Claude Code, leaving out any that Claude Tag doesn't support. It can therefore lack models you see in Claude Code itself.